Automatic test case generation in Anthropic's Developer Console uses Claude to produce test cases for a developer's prompts. Anthropic released it on July 9, 2024. A second Developer Console feature shipped that day: output comparison mode, which placed the outputs from different prompts side by side.